**Refactoring guide: turning an org chart into a flat roster**

Suppose a whiteboard plan for a document pipeline has three tiers: a director, an extraction manager and a verification manager beneath it, and workers beneath each manager. Claude Managed Agents multiagent sessions (beta) cannot express this tree. Delegation has a single level, so an agent configured with its own `multiagent` field is ineligible for a coordinator's roster, the list of agents the coordinator may spawn. Both managers would need that field.

**Step 1: remove the middle tier.** The director becomes the only coordinator and takes over the managers' planning.

**Step 2: promote the workers.** Each becomes a roster entry with a narrow prompt and a small tool set. Specialists of this kind are one of the good uses of delegation, preferable to a single agent loaded with every tool.

**Step 3: drop trivial roles.** A worker whose whole job is one small step costs a round-trip and a fresh briefing on each use, so the coordinator does that step itself.

**Step 4: resolve name clashes.** Two branches may each have had a "Checker". On one roster every name must be unique, and no agent should be called `self`. The `{"type": "self"}` entry needs no name, since the coordinator sees it under its own.

**Step 5: check the counts.** A roster holds up to 20 entries with no more than one `self`, and a session holds up to 25 child threads.

In the Python SDK, where `extractor` and `verifier` were created earlier without a `multiagent` field, this is the value passed as `multiagent` to the coordinator's `client.beta.agents.create` call:

```python
multiagent = {
    "type": "multiagent_20261001",
    "subagents": {"type": "enabled",
                  "predefined_agents": [extractor.id, verifier.id, {"type": "self"}],
                  "inline_agents": {"type": "disabled"}},
    "workflows": {"type": "enabled", "predefined_agents": [extractor.id],
                  "inline_agents": {"type": "disabled"}},
}
```